**Q: How often can I trigger a Claude Code routine through the API? We have several routines hooked to busy pipelines.**

Two hourly limits apply to the experimental routine fire endpoint (`POST /v1/claude_code/routines/{routine_id}/fire`), where a "fire" is a trigger that starts a run of a routine saved in Claude Code on the web:

- **Per routine:** up to 30 fires per hour. API fires, the **Run now** button in the web UI, and one-shot re-arms all share this allowance.
- **Per account:** up to 100 API fires per hour across all routines.

For example, clicking **Run now** 10 times leaves 20 fires for that routine's API callers in the hour. Four routines at 30 API fires each would total 120, which exceeds the account limit. Reaching either limit returns `429 rate_limit_error`. These limits might change while the API is experimental.